**Telling "nothing found" from "nobody looked"**

Reading a draft privacy write-up, a reviewing attorney named Yusuf sees no reference to earlier work. He cannot tell whether none exists or whether the search was skipped.

The `pia-generation` skill, from the privacy-legal plugin in Anthropic's anthropics/claude-for-legal repository, is written to remove that doubt. Before drafting a Privacy Impact Assessment (PIA), it has Claude check the outputs folder for prior work on the same activity. If nothing turns up, it tells Claude to say so explicitly:

> "No prior triage or PIA on this activity in outputs folder; this is a cold start"

Here "cold start" means there is no earlier output to build on. The statement is there so that the reviewing attorney knows the check ran and found nothing to reconcile.